Before approving a change to an online auction's listing writer, a reviewer wants to trace the path of one Claude call. The client has two registered functions, A and then B, and he asks which one touches the reply first and when the application sees anything.

A and B are Anthropic SDK middleware, code that runs around the HTTP send. Each attempt follows this route:

1. The SDK passes the request to A.
2. A forwards it to B.
3. B forwards it to the HTTP client.
4. The response comes back to B.
5. B returns it to A.
6. A returns it to the SDK.

So B handles the reply before A does. An automatic retry repeats all six steps, through both middleware. The application code receives its result from the SDK only after the last attempt.